During busy evenings, a language practice app occasionally shows learners a raw failure instead of a reply. The developer has been writing checks for HTTP status numbers. Claude for Foundation Models, the beta Swift package for Apple's Foundation Models framework on the OS 27 betas, already translates these Claude API failures into Apple's `LanguageModelError` cases.

Rate limit errors (HTTP 429) and overloaded errors (HTTP 529) both surface as `.rateLimited`. A request that runs past the configured timeout surfaces as `.timeout`. Both are caught in the same clause:

```swift
do {
  let response = try await session.respond(to: prompt)
  print(response.content)
} catch let error as LanguageModelError {
  // Handle .rateLimited and .timeout here.
} catch {
  // Everything else.
}
```

For `.rateLimited`, a common pattern offers three choices: answer that turn with `SystemLanguageModel`, queue the request for later, or show the learner a retry control.